**Q: Our app lets users choose a Claude model from a dropdown. If Anthropic ships a new tool version, do our pinned types break, and how do I know a model supports web search?**

Your pinned types keep working. Most Anthropic-provided tools on the Claude API end their `type` string with a `_YYYYMMDD` date, as in `web_search_20250305`. Anthropic releases a new dated version when a tool's behavior, schema or model support changes, and the older versions remain available so existing integrations continue to run.

The dropdown is the part that needs care. Supported models vary by tool and also by tool version, so you can't assume every model accepts every type. For web search and code execution, your code can check through the Models API whether a given model accepts the tool.